**Q: I've used P/Invoke for years to call native DLLs from C#. Why wouldn't I do the same for the Zoom SDK?**

The Zoom plugin's SDK wrappers guide, in Anthropic's knowledge-work-plugins repository, favors a C++/CLI wrapper over P/Invoke for using the C++ Zoom SDK from C#/.NET, and compares them on four points. Complex C++ objects are difficult with P/Invoke but natively supported in C++/CLI. Callbacks and delegates need manual marshaling under P/Invoke, whereas C++/CLI bridges them automatically. Object lifetime requires manual GC (garbage collector) pinning with P/Invoke and is handled automatically in C++/CLI. Finally, `std::function` patterns are not supported with P/Invoke, while C++/CLI works with them through `std::bind`.